**Tool input review for Claude Opus 4.5 and Claude Opus 4.1 projects**

Checking how you read tool input is a step on the way to Claude Opus 5.6 that applies to exactly two starting models: Claude Opus 4.5 and Claude Opus 4.1. If your Messages API code was written for either one, examine the part that reads a tool call's input before you run it on `claude-opus-5-6`. Code migrating from Claude Opus 4.6 or a later Opus model, or from Claude Sonnet 5, 5.5 or 5.6, doesn't have this item in the migration checklist.